Planning a cleanup job for a staffing agency, a developer sketches three steps: look up how Claude is set up in Slack, remove stale entries, and add new ones. He assumes that permission to change things includes permission to view them.

In the Claude Tag API, a beta for Claude Enterprise organizations, it doesn't. An Enterprise Admin API key needs one or both of two scopes, and no other scope grants access:

- `read:claude_tag` covers every `GET` endpoint.
- `write:claude_tag` covers every `POST` and `DELETE` endpoint.

His job starts with lookups, so its key needs both scopes. With `write:claude_tag` alone, the `GET` calls are unavailable. Such a key isn't completely blind, though: the response to a change still holds the changed resource, which is enough for logging what each write produced.